Building a Zoom Video SDK for Windows project from Git Bash can run into path conversion issues, and the Build Errors Guide in the Zoom plugin gives a command pattern that avoids them. MSBuild.exe is called by its full, quoted path, such as `"/c/Program Files/Microsoft Visual Studio/2022/Community/MSBuild/Current/Bin/MSBuild.exe"`. The `.vcxproj` file follows, along with `/p:Configuration=Release /p:Platform=x64 /t:Build /verbosity:minimal`. Paths containing spaces need escaping or quotes. What stops the conversion problem itself is starting the command line with `MSYS_NO_PATHCONV=1`.